**Glossary: four terms from measured latency searches on the Claude API**

These terms apply when many latency changes to a Claude API workload are weighed on an eval under an approved budget. A configuration is one setting of model, effort and thinking, and the baseline is the current setup.

**Cheapest route.** The least expensive measurement that is able to see a given change, which is the one to use when that change is measured alone. Timing a single request and sizing from logs reveal seconds and nothing about quality. A change measured that way still owes one encounter with the eval, either inside a combination or in the later step where each kept change is removed once.

**Kept, and trade.** A change earns "kept" by doing its job on this workload. Usually that means a shorter wait on the chosen metric. For a change that is a limit, it means quality held, reported with the number of tasks the limit ended and the new worst case. A trade is a kept change that costs quality or money.

**Combination.** A set of changes switched on together. The list starts with all changes off, followed by all kept non-trade changes on. That second set is then extended by one item in turn: each trade, and each "can't tell" change (one whose result was within the noise) that is still in play. Changes sized from the logs are not crossed into this list.

**Eligible.** A configuration, taken with the combination it carries, that passes three tests: it clears the quality bar, it holds any limit set on a second wait (a wait other than the chosen one), and its cost per task is within the cost limit. Failing any one of them removes it from the choice of results, however fast it is.